**We set a custom conversation retention period in claude.ai. Does it touch the Cowork and Claude Code desktop transcripts in the Compliance API, or only chats?**

It applies to them too, provided the period is finite. Anthropic's Compliance API calls these local session transcripts: records of sessions run on users' own machines in apps such as Cowork and Claude Code. The default storage time is 6 years. A finite custom conversation retention period, set on the Data and privacy page under **Organization settings** in claude.ai, replaces that default.

Two special cases exist. Local sessions with zero data retention (ZDR) in effect aren't captured at all. Organizations with HIPAA readiness enabled have only Cowork and Claude Code local sessions captured, with transcripts stored for 30 days.